**When access in one AWS region is not enough**

Access granted in a single region does not satisfy a cross-region inference profile on Amazon Bedrock. Such a profile belongs to a region group, and Claude model access has to be granted in each region of that group. The `us.` model IDs are profiles of this kind. This requirement is a prerequisite for running Claude Code GitHub Actions through Amazon Bedrock, alongside the basic one that access to Claude models is granted on Bedrock before setup starts.